**Q: Building a Claude Code plugin. The `/plugin` Errors tab shows `commands path not found:` and a long path. Meaning?**

Claude Code took a path from your `plugin.json` or your marketplace entry, resolved it against the plugin root, and found nothing at that location. The error comes with the guidance `Check that the path in your manifest or marketplace config is correct`, and the same message appears for `skills`, `agents`, and `hooks`.

The long path is the absolute path that Claude Code checked, so compare it with what's on disk. Either correct the path or create the missing directory, and then run this at the Claude Code prompt:

```text
/reload-plugins
```

Manifest paths are relative to the plugin root and start with `./`.